`go install` builds the `ant` CLI, Anthropic's command-line tool for the Claude API, from source. It requires Go 1.26.11 or later.

```bash
go install github.com/anthropics/anthropic-cli/v2/cmd/ant@latest
```

The resulting binary is placed in `$(go env GOPATH)/bin`. If that directory isn't on your `PATH` yet, add it:

```bash
export PATH="$PATH:$(go env GOPATH)/bin"
```